`403 Forbidden` fills the log of a headcount report at a ski resort operator. The same credential still fetches usage figures from the Claude Enterprise organization, so the developer suspects a typo in the header and starts rewriting the request.

The response body is the better place to look. When an Admin API key lacks a scope that an endpoint needs, the call fails with `403 Forbidden`, and the error message names the scopes that the endpoint accepts. A scope is a permission selected when an Enterprise Admin API key is created, and the key reaches only what its scopes allow.

The developer logs the full message and compares the named scopes with those on the key. A scope can't be added to an existing Enterprise Admin API key, so the fix is a new key that includes an accepted scope along with the ones already in use.